**Q: I've been telling my team that Anthropic's Privacy Policy changes about training on chats took effect on September 28, 2025. A colleague says that's wrong. Who's right?**

Your colleague. September 28, 2025 was the original effective date, but a follow-up update moved it to October 8, 2025. The shift applied to the set of changes first dated September 28, which covered model training, data retention and technical information. The October 8, 2025 update made one more minor change: it clarified language in Section 10 of the Privacy Policy about how Anthropic communicates with users and promotes its Services. Use October 8, 2025 as the effective date.